**Q: I have broad permissions in our issue tracker. If I ask Claude Tag to change something through the channel's connection, it inherits my permissions, right?**

It does not. A team connection, meaning a tool linked to the channel for everyone there, runs on Claude's own account in that tool. Claude can do only what that account allows, whatever your personal permissions are. Your admin sets the account up.

Attribution follows the same rule. Anything Claude does in that tool appears under Claude's account, not under your name, even though you made the request. Claude acts under your name only when it uses your personal connectors, the tools you set up in your own Claude account, where that feature is available to your organization.